For a school newsletter tool, a developer wants Claude to output a finished PDF. The draft request names Anthropic's ready-made PDF package but has no tools, and a teammate suggests that follow-up requests could omit the setup altogether.

Agent Skills on the Messages API need two parameters, and both belong on each request. The `container` parameter holds a skills list that selects which skills are available inside the execution container. The `tools` parameter must include the code execution tool, because skills execute through code execution in that container. With the Python SDK, both go into `client.messages.create(...)`, with no beta header:

```python
container={"skills": [{"type": "anthropic", "skill_id": "pdf", "version": "latest"}]},
tools=[{"type": "code_execution_20260521", "name": "code_execution"}],
```

Each skill entry has a `type` of `anthropic`, a `skill_id` and a `version`. The draft is completed by adding the `tools` line, and the follow-ups keep both.